Lena builds design prototypes and avoids the terminal, working in Claude Desktop's Code tab instead. Her teammates' costs roll up under the design team, but hers don't.

Her company's Claude apps gateway logs each billable request as a `spend.metered` event, and Lena's events have neither `billing_group` nor `billing_group_ignored`. For a Code tab user, the administrator should check the conditions for applying a gateway policy's `code` settings in the Code tab, since those must be met before Code tab spend joins a group's total.

Next, the administrator puts a setting such as `attributionProject`, which names the group, under the policy's `code` key. The same edit must rename every `cli` block to `code` so the gateway can start. Spend from Cowork, Chat, and other Code tab sessions can still be missing from the total.